**`docker compose pull` and `docker compose build` in a Claude Code setup script**

Adding `docker compose pull` or `docker compose build` to a Claude Code cloud environment's setup script helps when a project's Docker images are large or slow to pull. The setup script is a Bash script that runs before Claude Code launches, and the environment cache keeps the images it pulls, so each new cloud session has them on disk. The cache stores files only and does not preserve running processes, which means Claude still starts the containers in every session.